**Q: We're a big company with strict brand rules. Can someone stop people from changing the design system in Claude Design?**

Claude Design has an admin role for this purpose, aimed at larger teams. A person in that role can approve one standard design system and lock down edits. Anthropic's stated reason is that the work then always matches company guidelines. The role was announced as new in Anthropic's article "Claude Design now stays on brand for daily work," alongside a rebuilt import that accepts one or several design systems from a GitHub repo, design files, or raw uploads.